**Explanatory and Learning output styles in Claude Code**

"Explanatory" and "Learning" are output styles in Claude Code, and you enable either one in `/config`. With one of them on, Claude explains the *why* behind the changes it makes. The Claude Code team suggests these styles for people who want Claude Code to act as a learning tool that explains and teaches, in addition to writing code.